**Matching a task to the EasyGerber plugin for Claude**

This guide sorts common requests against what the Claude marketplace says about EasyGerber, a plugin that can be added to Claude for AI design, layout, and routing of PCBs (printed circuit boards). The listing is at claude.com/marketplace/plugins/easygerber.

*Starting a new board or changing an existing one.* The plugin's component named easygerber, all in lowercase, is described as covering both. Creating and revising EasyGerber circuit boards are among its stated actions, and EasyGerber board work is one of its listed uses.

*Looking over a board or getting it out of EasyGerber.* Inspecting and exporting boards belong to the same component.

*Removing a board.* Deletion is included, and it is the one board action that the description qualifies: the wording is "explicitly delete."

*Reporting a problem with EasyGerber.* Bug reports are another listed use. The easygerber component can submit EasyGerber feedback, which the description limits to feedback that the user has requested.

*Identifying what the plugin connects to.* That is the role of the plugin's other component, a connector named Easygerber with a capital E, which connects to www.easygerber.com. The connector and the lowercase easygerber component are the two items that the plugin includes.

For every action above, from creating a board to submitting feedback, the easygerber component is described as using EasyGerber's remote MCP tools, meaning tools offered over a network through the Model Context Protocol.